**Q: Our Claude workspace is on Anthropic-managed storage, and everything there is encrypted. That means we're on Enterprise Frontier Safeguards already, right?**

It doesn't. A workspace that uses Anthropic-managed storage is not on Enterprise Frontier Safeguards (EFS). The reason is that Anthropic stores copies of that workspace's prompts and responses. Those copies are encrypted, but Anthropic still holds them.

EFS, which is in beta, is Zero Data Retention (ZDR) for eligible organizations that use Claude's most capable models. With it, Anthropic doesn't retain your prompts and responses, and Sealed Safety Data goes to storage your organization owns. Customer-owned storage is part of what EFS is, along with review of Safety Cases by your own people.